A wind-farm operator is moving its turbine-maintenance assistant from a single VM to Kubernetes. On the VM, an engineer typed one command whenever the tunnel needed provisioning or a new certificate, and she wonders what the equivalent command is after the move.

The answer depends on how the MCP tunnel is deployed. MCP tunnels on Claude Platform (research preview) include a setup component, the `setup` binary inside the `mcp-proxy` image, and each deployment style launches it differently.

Under Compose, the operator starts it and names a subcommand, `init` or `renew-cert`:

```bash
docker compose run --rm setup init
docker compose run --rm setup renew-cert
```

Outside a Kubernetes pod both need `--output`, and `init` also needs `--api-url` or `API_URL`.

Under Helm, the operator relies on the chart instead, whose hooks and CronJobs run the setup component. On the new cluster, those take over from her typed commands.